For 365 days, Anthropic retains an entry showing that a member's Claude Code, running outside Claude Desktop, received the settings of a third-party (Desktop 3P) organization. The entry can't reveal which computer was involved. It holds the time, the Claude Code version, the member's Claude account ID, the organization's ID and inference provider, and fixed labels like plan type and product name. Usage analytics, when reporting is on, creates this entry as a Claude Code settings download record.